A staffing coordinator at a language-support firm tracks what each agent can handle and groups those abilities under headings. Her developer is syncing this into Zoom Contact Center, which has skills and skill categories, and asks which permissions the sync needs.

In the granular OAuth scopes reference of the Zoom plugin for Claude, both resources have `read`, `write`, `update` and `delete` scopes (app permission strings) ending in `:admin`, on `skill` and on `skill_category`. Create a skill category, for example, uses `contact_center:write:skill_category:admin`, and Get a skill uses `contact_center:read:skill:admin`.

Listing has separate scopes:

```
List skills            contact_center:read:list_skills:admin
List skill categories  contact_center:read:list_skill_categories:admin
List users of a skill  contact_center:read:list_skill_users:admin
```

A sync that first lists what exists and then creates missing entries needs the list scopes together with the write scopes.